The settings screen of an internal translation tool for a video-game publisher has a dropdown for routing, and its developer must decide which choices to show for each model. The tool uses Claude Models on Google Cloud (Google managed).

That platform has three endpoint types, and they don't cover the same models. Global endpoints and multi-region endpoints are offered starting with Claude Sonnet 4.5, Claude Haiku 4.5, and Claude Opus 4.5; a multi-region endpoint routes dynamically but stays within a geographic area. Regional endpoints are offered for Claude Sonnet 4.6 and earlier models.

The dropdown for Claude Sonnet 4.6 can therefore list all three types, while a newer model should list global and multi-region. A label such as "+10%" belongs beside both multi-region and regional, since each carries a 10 percent premium over global endpoints.